# Annotated code: predicting whether a plugin version can be served

Rolling a Claude Enterprise plugin back or forward uses one Plugins API call: `POST /v1/organizations/plugins/{plugin_id}` with `served_version_id` set to the target version. The call also pins the plugin to that version, and a pinned plugin cannot be unpinned. While content scanning (a claude.ai organization setting) is on, the target's `content_scan` governs the response. This Python function predicts it:

```python
def expected_outcome(content_scan):
    if content_scan is None:
        return "allowed"
    status = content_scan["status"]
    if status == "processing":
        return "409 scan_pending"
    if status == "completed":
        if content_scan["assessment"] in ("pass", "warn"):
            return "allowed"
        return "400 scan_failed"  # fail or unknown
    if status == "errored":
        if content_scan["reason"] == "scan_unavailable":
            return "rechecked"
        return "400 scan_failed"
```

**`None`.** A version that was never scanned has a `null` scan. It is not withheld from members and can be served, like `pass` and `warn`.

**`processing`, `fail`, `unknown`, and `errored` with any other reason.** Members cannot get the plugin while such a version is served.

**`scan_unavailable`.** The response does not reveal whether the plugin is withheld. The request checks the scan again and answers according to the result: `503` if it is still unavailable, `400 scan_failed` if the scan could not run.

**Which scan to pass in.** The plugin object reports only its served version's scan. Read the target with `GET /v1/organizations/plugins/{plugin_id}/versions/{version}`. This matters most for a waiting version, one stored but unserved until its scan finishes. If an API upload becomes the served version, that wait is canceled, and the waiting version is served only when someone chooses it.